# Before and after: four behaviors that Claude Code 2.1.257 changed

Claude Code 2.1.257 shipped on September 1, 2026. The comparisons below help when older habits no longer match what you see.

| Area | Earlier | From 2.1.257 |
|---|---|---|
| `/code-review --comment` on a GitLab merge request | Target reported as unsupported | Findings posted with `glab mr note` |
| `/btw` side-question history | `←`/`→` | `Shift+←`/`Shift+→`, or `[`/`]` |
| Ctrl+E on Bash and PowerShell permission prompts | Explained the command | Removed |
| Pinned TLS certificate check for the Claude apps gateway | Managed settings fetch | Also sign-in and token refresh requests |

The `/btw` keys walk through your recent side questions and then return to the live answer.

Two further changes do not fit in a table row. The first concerns artifacts in Cowork and claude.ai cloud sessions. When the artifact to be read belongs to someone else, you are always asked first. Running in auto mode, the permission mode that otherwise approves actions automatically, makes no difference to this prompt.

The second concerns logs for MCP servers. A server's URL or its request headers can carry credentials. The release redacted those credentials from MCP connection logs and OAuth logs, in both debug and error output, so a redacted value in such a log is expected behavior.

To see whether these changes apply to your installation, check its version:

```
claude --version
```